**Where does Anthropic document BAAs? I've also seen the phrase "Covered Models". Is that all in the same article?**

No, the material is spread over three articles, all in the "Privacy and legal" collection of the Claude Help Center (support.claude.com). BAA stands for Business Associate Agreement, and the article on these agreements for Anthropic's commercial customers is titled "Business Associate Agreements (BAA) for Commercial Customers". Two further articles deal with covered models: one is called simply "Covered Models", and the other is "Covered Models under a Business Associate Agreement (BAA)". Their titles are similar, so check which of the two you have open when your question concerns a BAA.